Ravi has just added a reusable instruction template to the server he runs for a finance team. His plan for trying it out is to write a throwaway script that calls the function and prints the result, something he would have to adjust for every new template.

The MCP Inspector offers a direct way to test it. What Ravi defined is a prompt, a pre-written instruction template on a Model Context Protocol (MCP) server. Once the prompt is defined, he opens the MCP Inspector, navigates to the Prompts tab, selects his prompt, and provides the required parameters. For a prompt named `format` that takes a document ID, he would select `format` and set `doc_id` to a value such as `outlook.pdf`. The Inspector then displays the generated messages that would be sent to Claude.